# Design note: keeping review instructions in effect

**Context.** Our repository gives review instructions to Code Review, the Claude Code feature that reviews GitHub pull requests, through a root `REVIEW.md` and several subdirectory `REVIEW.md` files. A review can skip some or all of them, so we are adopting authoring rules and a way to read the **Claude Code Review** check run.

**Authoring rules.**

1. Keep each `REVIEW.md` at 64 Markdown links or fewer. A file that carries more than 64 is skipped.
2. Keep links well formed. A malformed Markdown link that the review can't parse gets the file skipped, and the remedy is to fix or remove it.
3. State rules directly when a link causes a skip. If a `REVIEW.md` links to a file or folder that the pull request changes, and the review can't leave out only the lines with that link, the file is skipped. Writing the rule in `REVIEW.md` itself resolves this.

**Reading the check run.** These three messages, among others a check run can carry, tell authors what the review used:

| Message | What applied |
| :- | :- |
| "This review applied the repository's review instructions (REVIEW.md) from its default branch, which is not protected against direct pushes." | The root file only |
| "were not applied to this review: branch protection could not be confirmed" | No `REVIEW.md` at all |
| "include line(s) in the root REVIEW.md were skipped on this review" | The root file, without the files those include lines name |

An include line is a line in the root `REVIEW.md` that names another file to include.